**Q: A new teammate cloned our repo under a parent directory she had already trusted in Claude Code. Our deny rules work for her, but the allow rules don't seem to. Bug?**

That's the expected behavior. In a repository's committed `.claude/settings.json`, allow rules take effect only after each person trusts that folder itself. Trusting only a parent folder isn't enough. The same condition covers `extraKnownMarketplaces` entries, which register a plugin marketplace.

Deny rules and ask rules work differently: they apply in every session, whether the folder is trusted or not. So a rule such as `Read(./.env)` under `deny` applies for her right away, while `Bash(npm run *)` under `allow` waits. Once she trusts the repository's folder, the allow rules and marketplace entries take effect.